**I've signed a few contributor agreements over the years, and I assume the Claude for Legal one has the usual no-warranty language for what I submit. Is that right, and are there exceptions?**

That's right, with two exceptions. Under section 6 of the Individual Contributor License Agreement v2.2 for Anthropic's Claude for Legal project, you provide your Contributions (the original work you intentionally submit) on an "AS IS" basis, without warranties or conditions of any kind, either express or implied. The disclaimer applies unless applicable law requires otherwise or something else is agreed to in writing. Four warranties or conditions are named: title, non-infringement, merchantability, and fitness for a particular purpose. The clause introduces them with "including, without limitation," so the disclaimer is not confined to those four.